Dmitri, a performance engineer for an online electronics store, has been told that the assistant is slow and needs a way to break the delay into parts. A formula appears in Anthropic's "A guide to the anatomy of effective commerce agents," published September 2, 2026: task completion latency is the sum, over model turns, of time to last token plus tool processing.

Three levers follow from it. Fewer turns come from loading likely context up front, increasing model intelligence, and calling independent tools in parallel. Faster tools come from optimizing each tool's backend and dispatching tools eagerly as their arguments complete. Faster tokens come from choosing the model and its configuration by sweeping the eval suite. The levers sometimes compete, so Dmitri's target is the sum rather than any single one of them.